**When custom labels are missing from Claude apps gateway telemetry**

If sessions signed in through the Claude apps gateway export telemetry without the fixed labels an administrator defined, check `gateway.yaml` for a collector list under `telemetry.forward_to` and a value for `listen.public_url`. Without both, sessions don't receive the labels. Each replica of the gateway must also run Claude Code v2.1.281 or newer, so upgrading only some replicas isn't enough. These conditions govern `telemetry.resource_attributes`, the key where such labels are declared.